**A check before the coordinator writes**

Once the researcher, the librarian and the pricer have reported, the coordinator agent in the Claude Cookbook's sales-proposal example gets a second opinion before drafting. Its system prompt tells it to have the chosen case studies and the pricing framing reviewed first. The review comes from a fourth item in the `multiagent` config of Claude Managed Agents (beta), one that names a model and, unlike the three specialist agents, holds no tools and can be neither spawned nor messaged. This item is the advisor entry, written `{"type": "advisor", "model": ...}`.